Nadia's plugin talks to her team's ticketing service and needs each person's access token. In her first draft the token was visible as it was typed and ended up saved in `settings.json` with ordinary preferences.

A Claude Code plugin asks for values through `userConfig` in `plugin.json`, and one field changes how a secret is treated. Marking the option `"sensitive": true` masks the input and puts the value in Claude Code's credential store instead of `settings.json`.

```json
{
  "userConfig": {
    "api_token": {
      "type": "string",
      "title": "API token",
      "description": "API authentication token",
      "sensitive": true
    }
  }
}
```

Two side effects are worth knowing. A sensitive option gets no row in the `/config` panel. Also, if skill or agent content references it as `${user_config.api_token}`, the reference becomes a placeholder there, since only non-sensitive values are substituted in that content.